A developer of a warehouse-inventory agent wants to nudge Claude to wrap up, so her loop code will append a note such as "your next call is your last" to the end of each tool result. She plans to add a running clock the same way.

Both notes are signals: counts the model sees and can pace itself to, with nothing enforcing them. On the Claude API their placement needs care, because some Claude models read harness text (words added by the application's loop) inside or straight after a tool result as a possible prompt injection, meaning untrusted content posing as instructions.

Since this varies by model, she should read the migration guidance for her target model before adding any signal. For elapsed time, the preferred form is a new message, a mid-conversation system message where the model accepts one.